The Claude Tag API (beta, Claude Enterprise only) has two blind spots when you are verifying that a host stays blocked. Read-only domain entries can carry a priority that it doesn't display, and it can't read a Slack channel's own Bundle, so those must be inspected in claude.ai. Beyond these, a thorough search for exceptions takes in the allow entries of every Bundle, wildcard ones such as `*` and `*.example.com` included, the credentials of every Bundle, and the environment of each channel, which controls some requests that domain entries don't cover.